# Memo to new engineers: let the Anthropic PHP SDK client do the plumbing

Three pieces of infrastructure tend to get rewritten by people new to the Claude API in PHP. The SDK client already covers each of them.

**Page loops.** Results from the API's list methods come in pages, and it is tempting to write a loop that requests one after another. Each list response in the SDK already includes an auto-paginating iterator, so that loop is unnecessary:

```php
$client = new Client();

$page = $client->beta->messages->batches->list(limit: 20);

foreach ($page->pagingEachItem() as $item) {
    echo $item->id, PHP_EOL;
}
```

**Raw HTTP calls.** Sooner or later someone needs an endpoint that has no typed method. Sending that call through a bare HTTP library leaves authentication, retries and the client's other features behind. The `request` method keeps them while letting the caller specify the verb, path, query, headers and body:

```php
$response = $client->request(
    method: 'post',
    path: '/undocumented/endpoint',
    query: ['dog' => 'woof'],
    headers: ['useful-header' => 'interesting-value'],
    body: ['hello' => 'world']
);
```

**Request tracing.** OpenTelemetry records operations as spans. The SDK emits one for every request that it sends, on one condition: the application must have registered an OpenTelemetry tracer provider. From there the spans can be delivered to whichever observability platform the team runs. If no spans from the SDK show up, check first whether a tracer provider has been registered.

These features reinforce each other. The additional page requests triggered by the iterator and the calls made with `$client->request` are all sent by the SDK, so with a provider registered they are traced like any typed call.